With almost nothing left in this month's API allowance, a solo developer of a tabletop-campaign assistant on Claude Mythos 5.2 wants to learn whether her history-trimming code invalidates earlier reasoning.

On models with preserved thinking, editing an earlier turn invalidates every `thinking` block after it. The cheapest first test is the Claude API's token-counting endpoint, `/v1/messages/count_tokens`, which costs nothing, samples nothing and runs the same conversation check. She replays her captured conversations against it with `prefix_mismatch_behavior` set to `"error"`:

```text
python3 shared/preserved-thinking-migration/drop_block_probe.py captures/ --yes --count-tokens --mode error
```

Each 400 marks a break. The limit of this pass is that the counting endpoint returns no `input_transformations`, the response array that lists affected blocks. It answers whether anything is broken and where. Learning how many blocks were dropped takes a paid `/v1/messages` replay afterwards.